In a large monorepo, Dmitri's agent follows a style rule that he cannot trace. He has been deleting guidance files one at a time to find out which one is read and why.

Since the agent runs on the TypeScript Claude Agent SDK, he can log the `InstructionsLoaded` hook event. The callback's input always has `file_path`, `memory_type` and `load_reason`, which cover the file, its category and the cause of the load.

```typescript
type InstructionsLoadedHookInput = BaseHookInput & {
  hook_event_name: "InstructionsLoaded";
  file_path: string;
  memory_type: "User" | "Project" | "Local" | "Managed";
  load_reason:
    | "session_start"
    | "nested_traversal"
    | "path_glob_match"
    | "include"
    | "compact";
  globs?: string[];
  trigger_file_path?: string;
  parent_file_path?: string;
};
```

The four `memory_type` values are capitalized, while the five `load_reason` values are lowercase. Dmitri prints the optional `globs`, `trigger_file_path` and `parent_file_path` only when they are set.